**Cache-read share: 80%, 84% and 94%**

Cache-read share is the fraction of a Claude agent loop's input served from the prompt cache. Three numbers help interpret it. Under about 80%, look for something breaking the cache. At 84%, a loop matches the median seen over a full day of real traffic. At 94% or more, it matches the top 10% of loops, coding or not. Deep in a task, a well-built loop pays full price on less than 1% of its input.